**Q: The thinking info for a Claude model lists both "adaptive" and "enabled." They both sound like thinking is on, so what separates them?**

They differ in who controls the amount of thinking. Both are keys of the `ThinkingTypes` object in the Claude Models API, which reports the `thinking.type` values a model accepts on requests.

- `adaptive` says whether the model accepts thinking with type 'adaptive', in which the model decides whether to think and how much.
- `enabled` says whether the model accepts thinking with type 'enabled', which is extended thinking with a `budget_tokens` value set by the caller.

Each key is a `CapabilitySupport` object with a `supported` boolean. If you want to set `budget_tokens` yourself, `enabled` is the key to check.